Eliminating dropped reasoning is half of the target in a Claude API preserved-thinking migration; holding quality steady is the other half. On models such as Opus 5.5+, history edits surface as `prefix_binding_mismatch` entries when `drop_block` is set, so the repaired harness should produce none on the test slice (model-check entries are counted on their own). Its eval score should also differ from the original harness's existing score, Arm 1, by no more than noise. Together these make up the target for Arm 3 of the three-arm protocol.